**Q: I use Ghostty and wander off while Claude Code works. How do I get a desktop notification when it needs me?**

Use a `Notification` hook that returns an OSC `777` escape sequence in the `terminalSequence` JSON field. Terminals such as Ghostty and Warp read that sequence. This Bash script does it:

```bash
#!/bin/bash
input=$(cat)
title="Claude Code"
body=$(jq -r '.message // "Needs your attention"' <<<"$input")
seq=$(printf '\033]777;notify;%s;%s\007' "$title" "$body")
jq -nc --arg seq "$seq" '{terminalSequence: $seq}'
```

The `jq -nc --arg` call builds the JSON and escapes quotes, backslashes, and newlines in the message. Leave `async` and `asyncRewake` off, and use an interactive session. tmux and GNU screen need setup first: turn on `allow-passthrough` in tmux 3.3 or later, or keep Claude Code's window showing in screen.